**The Automated Reporting Pipeline: Excel, then PowerPoint, then PDF**

The Automated Reporting Pipeline is the third use case in the Claude Cookbook notebook "Claude Skills for financial applications" (October 15, 2025). It chains three document formats in order: an Excel analysis, a PowerPoint summary, and PDF documentation. The notebook presents this chaining as a production-ready pattern for automating complex reporting workflows with optimized token usage. Each Python step requests one Anthropic Skill:

```python
[{"type": "anthropic", "skill_id": "xlsx", "version": "latest"}]  # step 1: Excel analysis
[{"type": "anthropic", "skill_id": "pptx", "version": "latest"}]  # step 2: PowerPoint summary
[{"type": "anthropic", "skill_id": "pdf", "version": "latest"}]   # step 3: PDF documentation
```